One Cargo feature is enough for either form of Amazon Bedrock when you call Claude with the beta Anthropic Rust SDK:

```bash
cargo add anthropic --features bedrock
```

The choice between the two forms is made at the import from `anthropic::platforms`. Pick `bedrock_mantle` for `bedrock-mantle`, and pick `bedrock` for `bedrock-runtime`. Claude Platform on AWS is a separate platform with a separate feature, `aws`, whose module has the identical name. Microsoft Foundry follows the same pattern as Claude Platform on AWS: the feature to enable and the module to import are each called `foundry`.